**Briefing: the Wingify plugin in the Claude marketplace**

**What it is.** Wingify appears in the Claude marketplace as a plugin with 24 listed tools. The listing's pitch is to optimize digital experiences directly from Claude and "supercharge your CRO workflow." It describes Wingify as helping teams manage testing campaigns, review behavior insights, and analyze experimentation performance from within Claude.

**Reading results and details.** Reporting and lookup are covered by five tools. Campaign reports have two: `fetch_campaign_report_tool` and `fetch_campaign_daywise_data_report_tool`. For lookups there are `get_campaigns_overview_tool`, `get_campaign_variation_code_tool` and `get_account_details_tool`, named for an overview of campaigns, a campaign's variation code, and account details.

**Managing feature flag rules.** The plugin reaches beyond campaigns. Six of its tools, all starting with the prefix "fe_", manage the rules for feature flags, with one tool per operation. Creation belongs to `fe_create_feature_flag_rules_tool` and deletion to `fe_delete_feature_flag_rule_tool`. For retrieval, the plugin lists both `fe_get_feature_flag_rule_tool` and `fe_list_feature_flag_rules_tool`. Changes are divided between `fe_update_feature_flag_rule_tool` and `fe_toggle_feature_flag_rules_tool`.

**Telling the groups apart.** The reporting and lookup tools start directly with a verb, "fetch" or "get". In the rule tools the verb comes after the "fe_" prefix, so `fetch_campaign_report_tool` is a reporting tool even though its first two letters are the same as those of the "fe_" tools.